Years of open-source habit taught Kenji, a quantitative analyst, to wipe every printed result from a Jupyter notebook before sharing it. As he prepares an example for Anthropic's Claude notebook collection, he notices that existing files still show their results, and he wonders whether he should clean them up.

He should leave them. The CONTRIBUTING.md of the Claude Cookbooks (anthropics/claude-cookbooks) states in a note: "Notebook outputs are intentionally kept in this repository as they demonstrate expected results for users."

Outputs are the results that appear beneath a notebook's cells after they run. In the Claude Cookbooks they are retained on purpose, because they show a reader what results to expect. For Kenji, the saved outputs in those notebooks are no oversight, and stripping them would remove something the repository means to keep.